**I'm writing a unit test for code that handles Voyage AI's bit-packed embeddings. Is there a known input and expected output I can use?**

Yes. Voyage AI binary quantization turns each positive value into 1 and each zero or negative value into 0, then packs eight bits per integer with the leftmost bit as the most significant. The eight values in this Python test produce 01001101. As an unsigned integer that is 77, the `ubinary` result. The `binary` result uses offset binary, so it is 77 - 128 = -51.

```python
values = [-0.03955078, 0.006214142, -0.07446289, -0.039001465,
          0.0046463013, 0.00030612946, -0.08496094, 0.03994751]

bits = "".join("1" if v > 0 else "0" for v in values)
assert bits == "01001101"
assert int(bits, 2) == 77          # ubinary (uint8)
assert int(bits, 2) - 128 == -51   # binary (int8)
```

Note the strict `>`: an exact zero becomes bit 0.